A freelancer building a wedding-planning portal picked a generic login library with dropdowns for flow type, response delivery, and challenge method. She needs to know which choices work for letting couples log in with their Claude accounts.

The discovery document for signing in with Claude (in beta), which lists what the service supports, settles each dropdown:

| Field | Value |
| --- | --- |
| `response_types_supported` | `code` |
| `response_modes_supported` | `query` |
| `grant_types_supported` | `authorization_code`, `refresh_token` |
| `code_challenge_methods_supported` | `S256` |
| `authorization_response_iss_parameter_supported` | `true` |

She therefore sets the response type to `code`, the response mode to `query`, and the code challenge method to `S256`, since each is the only value listed for its field. The two grant types on offer are `authorization_code` and `refresh_token`. The final row shows that the `iss` parameter in the authorization response is supported.